**Q: Can Claude turn my meeting notes into a branded deck that I can open in PowerPoint?**

Claude Slides does this. It is the dedicated tool for presentations, and it makes on-brand decks from notes, from reports, or from a conversation you have already had with Claude. When the deck is ready, you can export it to PowerPoint or to PDF.

If you remember presentations as part of Claude Design, note that they now have their own tool in Claude Slides. In Team and Enterprise organizations, Claude Slides also has a setting of its own, located in **Organization settings > Artifacts**, so that is where an admin should look to manage it.